**Does restarting a process reset the single-use check on federated identity tokens? I figured a new process counts as a clean start.**

It doesn't. Under Workload Identity Federation, which swaps your identity provider's JWT for a short-lived Claude API access token, the check is tied to the JWT itself. By default, an identity token with a `jti` claim is accepted once. If a process exchanges that token, restarts, and presents it again, the exchange fails with the reason `jti_reused`. The same failure hits an Anthropic SDK refresh that rereads `ANTHROPIC_IDENTITY_TOKEN_FILE` before the file has been rotated. In both cases the exchange needs a JWT that has never been exchanged, so get a new token in place before the restarted process authenticates.